# How to take inventory of your Claude Platform administrative keys

An inventory records where each key came from and which jobs depend on it. Four changes from December 8 and 9, 2026 determine what to note.

**Step 1: Record each Admin API key's origin and age.** Centralized Management left beta on December 8, 2026, and a new key's reach came to depend on where it was created. Keys made at admin.claude.com work across all organizations of a parent organization, provided that the parent is enrolled and includes a Claude Enterprise organization. New keys from claude.ai or the Claude Console cover one organization. Existing keys kept their access, so an older key and its replacement can differ in scope.

**Step 2: Flag jobs that write telemetry destinations.** From December 9, 2026, Claude Console API keys, including Admin API keys, could only view and test them. Move any add, change, disable or delete operation to the Console, an admin sign-in to the `ant` CLI, or a service account's `org:admin` token. Leave `ANTHROPIC_API_KEY` unset with a sign-in or token.

**Step 3: Note Compliance Access Keys with `read:compliance_org_data`.** On December 9, 2026, such a key became able to read the organization's connectors and connector requests through the Connectors API, a part of the Admin API that was in beta for Claude Enterprise organizations. Approvals, denials and blocks made by Enterprise Admin API keys are recorded in the Compliance API's Activity Feed.

**Step 4: List jobs that touch the IP allowlist.** The Admin API gained read and replace operations for it on December 9, 2026, in beta, for Claude Console and Claude Enterprise (claude.ai) organizations. Check its credential requirements, beta header and limits before you assign a key.